**How to track Claude Science package mirror changes**

An organization can set a package mirror for Claude Science for the conda channel and another for the Python (pip) package index. The Compliance API reports a change to either one.

1. Call `GET /v1/compliance/activities` and keep paging until `has_more` is `false`.
2. For each `ClaudeOrganizationSettingsUpdated` activity in `data`, loop over its `updates` array.
3. Keep the entries typed `claude_science_package_mirror_conda_channel_changed` (the conda channel mirror) and `claude_science_package_mirror_pip_index_changed` (the pip index mirror).
4. Read `previous_value` and `current_value`. Each is a string holding the mirror's HTTPS URL, or null when no mirror is set.

This Python function covers steps 2 to 4 for one parsed activity:

```python
MIRRORS = {
    "claude_science_package_mirror_conda_channel_changed": "conda",
    "claude_science_package_mirror_pip_index_changed": "pip",
}

def mirror_changes(activity):
    for update in activity["updates"]:
        name = MIRRORS.get(update.get("type"))
        if name:
            before = update.get("previous_value") or "none set"
            after = update.get("current_value") or "none set"
            print(f"{name} mirror: {before} -> {after}")
```

A null `previous_value` followed by a URL shows a mirror being added, and a URL followed by null shows one being removed.

The feed returns each URL as it was saved: scheme, host, any non-default port, and path. A value such as `https://mirror.example.com:8443/conda` fits that form. Neither mirror setting accepts a username or password, a query string or a fragment in the URL, so an address like `https://user:secret@mirror.example.com/simple?x=1` cannot be saved.